"Do I need to sign up with Anthropic first?" asks a Ruby developer whose recipe-scaling app already lives in a Google Cloud project. She spotted Claude in Model Garden and wants it billed like her other Agent Platform usage.

What she found is Claude Models on Google Cloud (Google managed), where Google operates Claude models as part of Google Cloud's Agent Platform. It involves no Anthropic organization. Getting started means installing an SDK and then making a first request.

She installs the Anthropic SDK for Ruby and uses `Anthropic::VertexClient` with Google Cloud credentials. Her project needs the Agent Platform API (`aiplatform.googleapis.com`) enabled, and access comes from Agent Platform IAM roles.

The model ID in that first request needs care. Claude 4.6 and later models use their Claude API IDs. Earlier models put `@` in place of the hyphen before the snapshot date, as in `claude-haiku-4-5@20251001`.